Two sets of paths appear in the role policies for a car-rental chatbot's bucket: `slab/` and also `safeguards-data/slab/`. The developer suspects a copy-paste mistake and considers deleting the longer ones.

Both sets are intended. For customer-owned storage on Amazon S3, part of Enterprise Frontier Safeguards (EFS, in beta) on Claude Platform, five of the seven IAM roles have permissions that also apply to the same prefixes under `safeguards-data/`. Those five roles end in `ingest`, `read`, `maintenance`, `media-erasure` and `verify`. For example, `ingest` writes Sealed Safety Data under `slab/` and `media/`, so its permissions also cover `safeguards-data/slab/` and `safeguards-data/media/`.

The bucket's lifecycle rules and bucket policy cover these prefixes as well. The developer leaves the entries in place, since Anthropic's checks fail when they find a change to the roles or the bucket policy.